**Writing the start of the answer in a Claude Messages API request**

One way to constrain part of a response from the beta Claude Messages API is to supply its opening words, so that generation picks up where they stop. For a multiple-choice question, the last entry in `messages` could be:

```json
{"role": "assistant", "content": "The best answer is ("}
```

The returned `content` then carries the continuation, for instance:

```json
[{"type": "text", "text": "B)"}]
```

This technique is called prefill. Support depends on the model: where it is missing, `POST /v1/messages` answers such a request with a 400 error.